Results from a background tool call on the Claude Messages API arrive later than the call itself, as late results. When writing such an async tool, restate in its output which piece of work the text is about, and do so when reporting an error too. A build tool, for instance, could open with the name of its target. The example to follow is `run_tests` in Anthropic's Python tutorial, which puts the package's name at the start.